The "+ New Project" button starts the creation of a project in Claude. It sits in the upper right corner of the Projects section, which is reached by hovering over the left side of the account and clicking "Projects," or by going directly to claude.ai/projects. After clicking it, the user gives the project a name and a description. Claude will not have access to either of those details.